A school registrar exports a spreadsheet of new teachers, and Omar, the district's developer, feeds it to a script that opens Zoom accounts. Most rows go through, but one is rejected. That row's address was typed with a missing character.

Omar's log shows 400 Bad Request. The Zoom plugin's "User and Meeting Creation Chain" guide attributes this error during provisioning to invalid user data, and its fix is to check the email format and the required fields. So Omar inspects the data he sent for that teacher, corrects the address, confirms that nothing required is missing, and submits the request again.

The same guide lists a related best practice, "Validate input early", which means checking email format before making API calls. With that check in place, Omar's script can catch a malformed address before calling `POST /users`.